**Q: I'm filling in user profiles for our Claude API customers and can't find where the email address goes. Also, is a display nickname fine for `name`?**

You won't find an email field, because a user profile (the record Anthropic uses to attribute traffic to an end customer) has none. Send a hash of the address in `external_user_details.email_hash`.

As for `name`, skip the nickname. If you send the field, it should hold the customer's real-world name, which for a company means its legal name when you know it. When a name can't be shared, omit `name` and put a hash in `external_user_details.name_hash`. You compute both hashes yourself.